Revoking a connect token on a Claude Enterprise MCP tunnel has an operational cost: every cluster or host that uses the token disconnects, and each stays that way until it receives a new connect token. Once the revoke succeeds, the Owner and engineer carry straight on with the leak response. They do not hold off until the token's open connections have ended before checking the tunnel's certificates and tokens.